Each time Yuki deploys a new build of her server, connected clients log the restart as a crash, because their open streams simply vanish. She wants a planned shutdown to look planned.

The Model Context Protocol (MCP), version 2026-07-28, defines graceful closure for this. When a server ends a subscription on its own initiative, such as during shutdown, it SHOULD respond to the original `subscriptions/listen` request with a successful completion result before closing the stream:

```json
{
  "jsonrpc": "2.0",
  "id": 1,
  "result": {
    "resultType": "complete",
    "_meta": {
      "io.modelcontextprotocol/subscriptionId": 1
    }
  }
}
```

The result carries no method-specific data beyond the standard result fields and subscription metadata. Its `io.modelcontextprotocol/subscriptionId` matches the `id` of the originating request. Yuki's shutdown routine now loops over the open subscriptions, sends each this response, and then closes the stream.